Three clients signed with Tomasz's marketing agency in one week. The agency already keeps a standard welcome layout in Valuecase, and he wants a tailored copy for each client, labelled with the agency's own fields, without hopping between browser tabs.

Valuecase MCP, the connection between Claude and a Valuecase workspace that is listed on the Claude marketplace as the Valuecase App, handles these jobs. A space in Valuecase is a digital sales room or an onboarding space. With Valuecase MCP, users can spin up personalised spaces from templates, set custom properties, and filter their Spaces, all without switching tools. Tomasz can therefore ask Claude to create a space for each client from the agency's template, set the custom properties on each one, and later filter his Spaces to find the ones he needs.